A legal operations specialist configuring the ip-legal plugin from Anthropic's claude-for-legal repository wonders which component decides where a draft letter gets saved, and whether anything will judge if sharing context between clients is wise. The matter-workspace skill, which manages per-client folders, sets limits on both.

It does not auto-route outputs. Its role is to tell a substantive skill, one that does the actual legal work, which matter folder is active. That substantive skill decides where to write and what to put there.

Nor does it decide whether cross-matter access is appropriate. It reads the `Cross-matter context:` flag in the practice-level CLAUDE.md and obeys it. The specialist should look to the substantive skill for questions about output location, and treat the flag's setting as a choice the people running the practice have to make.